Developers who already run a compaction loop against the Claude API can keep most of it when moving summarization off the conversation's path. They send the same compaction request, receive the same summary block, continue from the summary the same way, and treat errors or an absent summary as before. Only timing shifts: turns keep flowing on the unshortened history during the request, and replacing old messages is deferred until the block is back. Those two changes define background compaction, a beta capability also called async compaction.